After editing a meeting or memo, a user may want the AI processing done again without losing the changes. Preview-first output, backup-on-apply writes and edit-preserving merges serve that case: the new result appears as a preview, applying it creates a backup, and the merge retains what was edited. The re-run of the AI pass with these safeguards is a listed feature of the Minutes Conversation Memory plugin in the Claude marketplace.